"Green at last. Can I close the ticket?" writes a developer at a recycling hauler after setup passed with a new token on the route tools' Claude Enterprise MCP tunnel. A few things remain.

First, finish whatever install or procedure setup interrupted. An Owner or Primary Owner then revokes the install's setup tokens, and Helm installs delete any `tunnel-setup` Secret.

Next comes a check of the tunnel's certificate authorities (CAs), and its timing varies. If setup added a CA, or the procedure that led here goes on to serve a new certificate, wait until that certificate is served. In every other case, check immediately.

Finally, see whether to switch to a CA that setup added, unless setup interrupted a CA replacement. Research preview tunnels need release 3.0.0 or later for these steps.